**`--load` and the `--load-*` flags (MCP Inspector CLI)**

`--load` is the MCP Inspector's load test flag, and it is available only in the CLI client selected with `mcp-inspector --cli`. A family of `--load-*` flags accompanies it to shape a run and to judge the outcome. Members of that family include `--load-concurrency`, `--load-duration`, `--load-rate`, `--load-scenario` and `--load-max-p99`. The web and TUI clients do not define any of them.